**Enforce verdicts**, a switch on the Inference hooks settings page in claude.ai for Claude Enterprise organizations, is also the manual reset for the circuit breaker. The breaker trips after sustained webhook failures attributable to the organization's AI security server, and enforcement stops while it is tripped. Recovery takes two steps in order: repair the server first, then turn **Enforce verdicts** back on, which resets the breaker.